**How to start a comps sheet inside Excel with Office JS**

These steps follow the comps-analysis skill in Anthropic's anthropics/financial-services repository, which instructs Claude on building comparable company analyses ("comps"), spreadsheets that compare peer companies. They apply when Claude runs inside Excel as an Office Add-in. For a standalone .xlsx file, the skill calls for Python with openpyxl instead, writing formula strings such as `cell.value = "=E7/C7"`.

1. Use Office JS directly, wrapping the work in `Excel.run(async (context) => {...})`.

2. Write the title before merging. Calling `.merge()` and then setting `.values` on the merged range throws `InvalidArgument`, because the range still reports its pre-merge dimensions. Put the value in the top-left cell alone, then merge and format the full range:

```js
ws.getRange("A1").values = [["TECHNOLOGY — COMPARABLE COMPANY ANALYSIS"]];
const hdr = ws.getRange("A1:H1");
hdr.merge();
hdr.format.fill.color = "#1F4E79";
hdr.format.font.color = "#FFFFFF";
hdr.format.font.bold = true;
```

3. Show the user the header layout before filling in any data.

4. Enter the raw inputs, show the input block, and confirm its sources and periods with the user before building formulas.

5. Write calculations through `range.formulas = [["=E7/C7"]]`, not through `range.values`. Excel recalculates natively, so there is no separate recalc step. Colors and fonts are set with `range.format.*`.

6. Show the calculated margins and sanity-check them with the user before moving to valuation.

7. Show the valuation multiples and confirm that they look reasonable before adding statistics.

The pauses in steps 3, 4, 6 and 7 are deliberate. The skill tells Claude not to build the entire sheet end-to-end and then present it, since confirming each part catches errors early.